**Revoke API Key (Claude API, beta)**

Revoke API Key is an endpoint among the Claude API's beta organization endpoints, called as `POST /v1/organizations/api_keys/{api_key_id}/revoke`. It turns off the API key whose ID appears in the path, and it does so for good. A revocation can't be undone, so the ID in `api_key_id` deserves a check before the request goes out. Once the call succeeds, requests that use the key are refused.